**Does the URL policy go on the request?**

*Without the tool runner, where do I attach my URL policy? I looked for it among the `messages.create` arguments. Also, who shuts the browser down?*

In Anthropic's manual loop for the beta browser toolset, the URL policy, a check the SDK runs for `navigate`, goes to the driver's constructor. Closing is handled by the code that wraps the loop. With `MyBrowser` as your driver class and `backend` as your browser automation wrapper, Python uses a `with` block:

```python
with MyBrowser(backend, url_policy=url_policy) as browser:
    ...  # loop
```

TypeScript passes an options object and closes in `finally`:

```typescript
const browser = new MyBrowser(backend, { urlPolicy });
try {
  // loop
} finally {
  await browser.close();
}
```

A call made after `close` raises `ToolsetUsageError`, so keep the whole loop inside.